**Q: I'm shipping an integration on top of Claude's Usage and Cost Analytics API. Should my app identify itself in requests somehow?**

Yes, set the User-Agent header. Anthropic asks integration builders on the Usage and Cost Analytics API (beta) to do so because it helps Anthropic understand usage patterns. The suggested form carries an app name, a version and a URL:

```text
User-Agent: YourApp/1.0.0 (https://yourapp.com)
```

Swap in your own product's name, version number and address. This header goes alongside the ones every request already needs: your credential, `anthropic-version`, and `anthropic-beta: analytics-usage-cost-2026-08-24`.